**Seeing a finished plan before trying one**

Amara is a technical writer asked to tell her team whether a planning plugin suits them. A short description does not settle it for her; she wants to look at a complete result first.

The plugin, html-plan, comes with one. Within html-plan, in the anthropics/claude-plugins-community GitHub repository, a full example plan sits at this path:

```
skills/html-plan/examples/scheduled-send.html
```

The README points to this file as the place to see a full plan. Amara can read it against the format that html-plan describes: one HTML page, arranged as a tree of claims with a Title and three levels, numbered decisions, and a **Respond** button. The repository is deprecated and will be archived and then deleted; it directs people to claude.ai/plugins to find plugins.